**Are an MCP server's tools switched off until I opt in, in Claude Managed Agents?**

They are not. In the beta Claude Managed Agents API, `BetaManagedAgentsMCPToolsetDefaultConfigParams` holds the default configuration for all tools from an MCP server, and its optional `enabled` field defaults to true if you don't specify it. To have the tools disabled by default, set the field yourself:

```json
{ "enabled": false }
```

The type's other optional field, `permission_policy`, is the default permission policy for tools from that server. The resolved version of these defaults is a separate type named `BetaManagedAgentsMCPToolsetDefaultConfig`.